**Q: Once a proposal goes out, is it true the proposal-builder skill wants even my lost bids written down?**

A: Yes. In Anthropic's small-business plugin, the skill tells Claude to record what happened after a proposal is sent: won, lost or no response, with the final price and the reason if known.

Won proposals become future comparables, the past jobs used to price new ones. The skill calls lost ones just as valuable because they sharpen the next quote, and its example is knowing that USD 18,650 lost the Ridgeline job to a competitor at USD 16,000. It also notes that nothing else in the plugin captures this, and that owners almost never track it themselves.